**Q: After switching MCP beta headers, `content[0]` is sometimes not the answer I expect. What's sitting in front of it?**

Most likely an `mcp_tool_listing` block. With the `mcp-client-2026-09-15` beta header, available on the Claude API and Claude Models on Google Cloud (Anthropic managed), a response for which the API fetched an MCP server's tool list opens with these blocks. There is one per server fetched, so two fetched servers put two of them at the start.

Code that reads `content[0]` must skip past them, and it shouldn't assume a fixed count, since the number follows how many servers were fetched for that response. Skip them only when reading. When you return the assistant message in the next request, the blocks stay in it.